`while True` drives this Claude Fable 5.1 agent loop in the Anthropic Python SDK. Each pass calls the API, appends `response.content` unmodified as the assistant turn with its thinking blocks, and only then checks the stop reason. Any value other than `"tool_use"` breaks the loop. The `betas` value enables turn-scoped system messages, a beta feature; `client`, `tools` and `messages` are created before the loop.

```python
while True:
    response = client.beta.messages.create(
        model="claude-fable-5-1",
        max_tokens=16000,
        betas=["mid-conversation-system-clear-at-2026-08-21"],
        tools=tools,
        messages=messages,
    )
    messages.append({"role": "assistant", "content": response.content})
    if response.stop_reason != "tool_use":
        break
    # run the requested tools and append their results here
```